`/claude-api build-eval` ends differently when another claude-api skill workflow sent the user to it. If the caller was `/claude-api hillclimb`, `/claude-api cost-optimize`, `/claude-api latency-optimize` or `/claude-api migrate`, it does not recommend a next workflow. It still completes its "Make it durable" step, the decision on whether and how to commit the eval to the repo, and only afterwards goes back to the workflow that called it.